**@-mentioning a Claude Code subagent to read or update its memory**

An @-mention such as `@agent-code-reviewer` addresses a specific Claude Code subagent, and the same prompt can direct how it uses its persistent memory, the directory enabled by the `memory` frontmatter field. To have it consult the memory before starting work:

```text
@agent-code-reviewer Review this PR, and check your memory for patterns you've seen before.
```

To have it update the memory, put the request in the prompt that starts the task:

```text
@agent-code-reviewer Review this PR, then save what you learned to your memory.
```

Both prompts depend on auto memory being on, since `memory` does nothing otherwise.